Before moving an existing Claude Messages API call into bulk asynchronous processing, check its parameters. Remove `stream`, `speed` and `fallbacks`, make sure `max_tokens` isn't `0`, and drop any use of async tools, namely the wait tool or a `status` on a `tool_result`. None of these is allowed in a request submitted through the Message Batches API (`POST /v1/messages/batches`).